A Claude Code background session, started with `--bg`, honors your acceptance of the `bypassPermissions` warning dialog when that acceptance is recorded in user or managed settings. With no acceptance recorded, this command is refused:

```bash
claude --bg --permission-mode bypassPermissions
```

Accept the dialog in an interactive session first, then start the background session. The dialog asks you to take responsibility for actions performed without permission checks.